An IT manager at a logistics company is setting up agents on Lindy, the AI-powered automation platform. He notices that a model is already selected and asks whether he is locked into it, and what other customers tend to do.

He is not locked in. Lindy chose Claude as its default model, implementing Claude Sonnet 3.5 for its agents, but customers can select alternative large language models (LLMs). According to Anthropic's case study, they rarely do. Luiz Scheidegger, Head of Engineering at Lindy, said: "Almost no one overrides the default LLM." He continued: "The vast majority of all model calls on the platform are for Claude." The case study links this pattern to customers having experienced the quality of the Claude-powered agents.